**I'm scoping a ticket to leave the `skills-2025-10-02` beta of the Claude Skills API. Is it really just deleting one header?**

The header is one of four tasks:

1. Stop sending `anthropic-beta: skills-2025-10-02`. In an SDK, call `client.skills` instead of `client.beta.skills`.
2. Rename fields: `display_title` becomes `display_name`, `latest_version` becomes `latest_version_id`, and comparisons on `source` move to `source.type`.
3. Replace stored epoch-microsecond versions with the version's `id`, or use `latest`.
4. Go through your delete calls, because `DELETE /v1/skills/{skill_id}` now takes every version with the Skill.

Budget real review time for the fourth task, since the beta refused that delete while versions existed. The migration is optional: requests that still send the header keep working and keep returning the beta response shapes.